Tidying a GoHighLevel contact list involves several recurring chores: looking up a person or a segment, viewing a full card for a single contact, catching duplicate records and blank fields, entering new people, and updating tags or fields across many contacts. MakeBox AI offers a plugin in the Claude marketplace that covers these chores from the chat, called Contact Manager for GoHighLevel.